Click-to-WhatsApp, Messenger and Instagram Direct ads, along with Instagram post ads, are among the ad types covered by one part of a Claude marketplace plugin. Its coverage also extends to campaigns, ad sets, ads, lead forms, audiences, pixels and conversions. That part is named meta-ads, carries the description "Meta Ads (Facebook and Instagram) with Opus Growth", and appears under "What's included" in the listing for Meta Ads by OG: Facebook & Instagram Ads.